**Q: Where do network rules, file read/write rules and a custom ripgrep path go in the TypeScript Agent SDK's sandbox config?**

Each has its own field in `SandboxSettings`, the object passed as the `sandbox` option of `query()`. All three default to `undefined`.

- `network` takes a `SandboxNetworkConfig` for network-specific settings.
- `filesystem` takes a `SandboxFilesystemConfig` for read/write restrictions.
- `ripgrep` takes `{ command: string; args?: string[] }` and configures a custom ripgrep binary for sandbox environments.

```typescript
options: {
  sandbox: {
    enabled: true,
    network: { allowedDomains: ["example.com"] },
    filesystem: { denyRead: ["/srv/archive"] },
    ripgrep: { command: "/usr/local/bin/rg" }
  }
}
```

The domain and paths here are placeholders. Keep `enabled: true` in the object, because the sandbox is off by default.